**Request hook exit codes 0 and 2**

Exit codes are how a request hook, the `request` executable of Claude Code's self-hosted Agent Proxy, gives its answer. Exit 0 passes the request, and Anthropic checks it as it does without a hook; the hook doesn't need to read standard input to the end. Exit 2 blocks the request, and the session receives a 403 whose body is the hook's standard error, or empty if nothing was written there. Standard output is ignored for both codes.

```sh
echo "blocked by hook" >&2 || exit 1
exit 2
```